**My Claude for Government Analytics API totals don't match the Analytics page. Which one is wrong?**

Probably neither. Compare against the page's **Breakdown** tab, whose totals match the API's for the same UTC days. The page's other totals can differ for several reasons:

- **Seat tiers:** the API counts Anthropic-managed and self-managed tiers together, while those totals show one kind at a time.
- **Cached input:** `total_tokens` includes input written to or read from the prompt cache. Outside **Breakdown**, the page's input tokens leave it out, as the API's `uncached_input_tokens` does.
- **Time:** those totals follow your browser's time zone and include the latest usage.

The **Credit burndown** chart has one more cause: it counts all organizations on a shared billing account together, apart from deactivated ones.